A facilities director at an industrial equipment manufacturer, Tomasz Wieczorek, has been told that the company may host Claude in its own server hall. Before he plans for it, he needs to know which parts of the job fall to his crew and which fall to someone else.

Under Claude via AWS AI Factories, announced by Anthropic on Dec 2, 2026 for enterprises in approved geographies, the work is divided between two parties. AWS builds and operates a dedicated deployment inside the enterprise's own data center. The customer provides three things: the data center space, the power, and the cooling. For Tomasz, that means his planning covers room for the deployment, electricity to run it, and cooling for it, while building and operating the deployment itself belongs to AWS.